Claude can offer alternative versions of a slide that it generated when the first one isn't communicating effectively. In Claude.ai, the follow-up message names the slide, states what it should communicate and requests other approaches. An example: "Slide 7 feels cluttered and the data visualization isn't clear. Here's what I want to communicate: [your idea]. Can you suggest three different visual approaches? I'll pick the one that fits best." The user then chooses among the suggestions.